# Decision guide: what to ask Claude after it finds comparable deals

Claude, connected to your CRM (customer relationship management system), has already pulled past opportunities that resemble your current deal. Your next request depends on what you still lack before the call.

**One past deal looks almost the same as yours.** Ask Claude to pull that opportunity's complete CRM details. You can request every note, the activity timeline, the people involved, the progression through stages and the final contract terms.

**You understand the patterns but not what to say.** Request talking points. Claude can convert approaches that worked in comparable wins into material for your next conversation. Name a quantity, such as 5-6, and ask for conversational wording rather than a formal script.

**The buyer is also evaluating a competitor.** Have Claude search the web for that competitor's current positioning and messaging, then create a comparison document. It can cover where you genuinely win on this buyer's priorities, how to differentiate without attacking, and specific language for the question "how are you different from them?"

**The analysis lacks informal context.** A CRM captures structured data such as deal size, stage and close date. Informal thinking and notes tend to sit in sources like email or Slack. Connect those tools so Claude can find and synthesize structured and unstructured intelligence together.

| What is missing | Next step |
|---|---|
| Depth on one deal | Pull the full CRM record |
| Words for the call | Ask for talking points |
| Competitive answer | Web research and a comparison document |
| Informal notes | Connect email or Slack |